# Questions and Answers: When Claude Asks Before Sending a Teams Message

These answers cover the Teams write tools in Claude's Microsoft 365 connector, for work or school accounts whose admin has enabled write tools.

**What happens on Free, Pro, Max, and Ultra?**
Outside "Automatically approve" mode, Claude asks by default. You can choose Always allow for these tools, just as you can for any other tool.

**What happens on Team and Enterprise?**
In chat and Cowork, Claude asks you to confirm each time before it sends a chat message or posts or replies in a channel. There are two exceptions: your admin set the Teams tool for that action to Always allow on or after November 9, 2026, or your organization added the connector for the first time after November 9, 2026. Under either exception, Claude asks by default, and you can choose Always allow if your admin allows it.

**Why might Claude stop asking although I changed nothing?**
Under those exceptions, an Always allow choice that you made in the past can take effect right away.

**What changes on December 9, 2026?**
On or after that date, Team and Enterprise users can choose Always allow for any of these tools that their admin sets to Always allow.

**Do the exceptions hold for every organization?**
No. They don't apply in organizations that have enabled HIPAA.

**Can Claude send without asking anyone?**
It may. If your admin sets one of these tools to Always allow, Claude may use it with no prior confirmation in "Automatically approve" mode and in some scheduled tasks, such as a Claude Code routine or a cloud scheduled task set to "Automatically approve."